# Troubleshooting: HTTP 400 from List RBAC Roles

**Symptom.** A request to `GET /v1/organizations/rbac_roles`, the Claude API endpoint that lists an organization's RBAC Roles (beta organization API), returns status 400 instead of a list of roles.

**Look at the error code, not just the status.** The endpoint defines two error codes of its own, and both arrive with HTTP status 400:

- `organization_type_not_supported`
- `parent_organization_required`

Because the status is identical, it cannot tell them apart. The distinguishing value sits in the response body at `error.details.error_code`. The endpoint can also return the Claude API's general HTTP errors, so handling code should not assume that every failure carries one of these two codes.

**Confirm that the organization is eligible.** The RBAC Roles API is offered only to Claude Enterprise organizations. Check the organization's type before spending time on the request itself.

**Reduce the request to its simplest form.** Both query parameters, `limit` and `page`, are optional, so a minimal call omits them:

```bash
curl https://api.anthropic.com/v1/organizations/rbac_roles \
    -H 'anthropic-version: 2026-10-21' \
    -H "Authorization: Bearer $ANTHROPIC_API_KEY"
```

The key travels in the `Authorization` header as a Bearer token. This endpoint treats the `anthropic-version` header as optional.

**Add parameters back one at a time.** If the minimal call succeeds, review the values that the original request sent. A `limit` must be at least 1 and at most 1000.

**A related non-error.** A successful response that seems to be missing roles may simply reflect the page size, since `limit` falls back to 20 when it is not set.